Setup is finished, and a product counsel sits wondering what to try. The cold-start-interview skill of Anthropic's product-legal plugin (claude-for-legal repository) tells Claude to ask, after writing the practice profile, "Want to see what I can help with?" If she says yes, she gets a tailored list of three strengths.

`/product-legal:launch-review` takes a product requirements document (PRD) and returns a review memo against her review framework and risk calibration. `/product-legal:is-this-a-problem` triages a Slack question quickly into fine, needs a real look, or stop. `/product-legal:marketing-claims-review` checks copy for claims needing substantiation, comparatives, superlatives and promises the product can't keep.

The offer covers both not knowing what to do first and not knowing what the plugin can do. It is skipped if she already named a concrete first task during the interview. Every output is a draft for attorney review.